`/review-commerce-agent`, a command of the commerce-builder Claude Code plugin in anthropics/commerce-agents, accepts an argument with this hint:

```
[where the agent's code is, and what prompted the review, if known]
```

It runs in four steps. Steps 1 to 3 map the user's shopping or merchant agent, write a decision record and produce a conversion table; when only a review is wanted, the work ends there. Step 4 converts the rows of that table which the user picks. If there is no agent to read, the command stops and suggests `/scaffold-commerce-agent`.